**Claude Desktop converts `.ppk` keys for some of our Windows users but not others. What decides it, and what do we do for the rest?**

For SSH remote sessions, Claude Desktop doesn't convert a PuTTY `.ppk` key to OpenSSH format in these cases:

- The key has no passphrase, and its file is on a network share, on a different drive from the app's application-data directory, or encrypted by Windows.
- Only `~/.ssh/config` names the file.
- The device runs a Claude Desktop version before 18.35363.0.

Because `ssh` can't read `.ppk` files itself, those users need a manual step. Export the key in OpenSSH format, and have the user select the exported file as the connection's identity file.